# Questions administrators ask about Claude Code plugin policy

Managed settings are the Claude Code settings that an organization deploys. Channels let certain plugins push messages into sessions. The answers below cover cases where a plugin or channel setting reaches further, or less far, than it first appears to.

**We use Anthropic Console API keys. Do we need `channelsEnabled`?**
Console accounts that authenticate with an API key have channels allowed by default. That changes when your organization deploys managed settings: from then on, Claude Code blocks channels on those accounts until managed settings contain `"channelsEnabled": true`.

**Does an empty `allowedChannelPlugins` array shut out every channel plugin?**
It blocks all of them with one exception. A user can still load a channel plugin with the `--dangerously-load-development-channels` flag.

**Does our marketplace blocklist apply only inside Claude Code?**
It can apply on claude.ai as well. If you set `blockedMarketplaces` in the claude.ai admin console, claude.ai applies it whenever anyone in your organization adds a plugin marketplace from a git repository on claude.ai.

**We never set `disableCommandPluginSources`. Why are command-sourced plugins disabled?**
The `command` source installs a plugin by running a marketplace-declared command on the user's machine. While `disableCommandPluginSources` (v2.1.229 or later) is unset, Claude Code follows `allowManagedHooksOnly`, so restricting hook execution to managed settings disables command sources too. To allow them explicitly, put this in managed settings:

```json
{
  "disableCommandPluginSources": false
}
```

**Our Agent SDK application passes `disableAllHooks: true` in its `managedSettings` option. Are command sources off?**
That option doesn't disable command sources by itself.